Too much effort, an effort setting above what the task needs, has recognizable symptoms in Claude Chat and Cowork. Responses become more verbose with no gain in quality, or the scope grows past what was asked. Claude may also reach a correct answer, keep verifying and talk itself out of it. Turn effort down and see whether these problems go away.